**I'm building a little status report for our Claude batch runs in Go. Is a pass/fail column enough per request?**

Plan for four values. Every request in a Message Batches API batch ends as succeeded, errored, canceled or expired, and the Go SDK has a type for each. Call `AsAny()` on `result.Result` and use a type switch, where `result` comes from the `ResultsStreaming` stream:

```go
switch r := result.Result.AsAny().(type) {
case anthropic.MessageBatchSucceededResult:
    fmt.Println(result.CustomID, "succeeded")
case anthropic.MessageBatchErroredResult:
    fmt.Println(result.CustomID, "errored:", r.Error.Error.Type)
case anthropic.MessageBatchCanceledResult:
    fmt.Println(result.CustomID, "canceled")
case anthropic.MessageBatchExpiredResult:
    fmt.Println(result.CustomID, "expired")
}
```

A single "fail" value would hide differences that affect the next step. An expired request should be resubmitted, while an errored one of type `"invalid_request_error"` needs fixing first.